`anthropic-beta: ce-plugins-2026-09-01` is a header that the Download Plugin Version Archive endpoint of Anthropic's Plugins API accepts but does not require. Claude Enterprise callers may send it or leave it off. Leaving it off carries one obligation: the request must then include the `anthropic-version` header, for example:

```
anthropic-version: 2026-10-21
```